**Our team authenticates Claude Code through `apiKeyHelper`, so /login only confuses people. Any way to hide it? And /logout?**

Each command has its own environment variable. `DISABLE_LOGIN_COMMAND=1` hides `/login`, which is useful when authentication is handled externally through API keys or `apiKeyHelper`, as in your setup. `DISABLE_LOGOUT_COMMAND=1` hides `/logout`. To hide both every time `claude` runs, add the pair under the `env` key in a `settings.json` file:

```json
{
  "env": {
    "DISABLE_LOGIN_COMMAND": "1",
    "DISABLE_LOGOUT_COMMAND": "1"
  }
}
```

Claude Code reads these values directly from the file, so they take effect no matter how `claude` was launched.